**Q: One pair of scopes, `group:read:settings` and `group:update:settings`, is what's listed for every kind of Zoom group setting, isn't it?**

It isn't. In the granular OAuth scopes reference of the partner-built Zoom plugin (anthropics/knowledge-work-plugins), group settings fall into three kinds, each with its own read and update scope:

- A group's settings: `group:read:settings` and `group:update:settings`.
- Locked settings: `group:read:lock_settings` and `group:update:lock_settings`.
- A group's webinar registration settings: `group:read:registration_settings` and `group:update:registration_settings`.

Every one of these six scopes is listed with an `:admin` or `:master` suffix. "Update locked settings", for instance, appears as `group:update:lock_settings:admin` and `group:update:lock_settings:master`, and the general `settings` scopes are not listed for that endpoint.